**Workspace trust dialog for `--add-dir` directories**

The workspace trust dialog is how you save trust for a directory that you pass to Claude Code with `--add-dir`, so that its plugin settings (`extraKnownMarketplaces` and `enabledPlugins`) stop being skipped by the trust check in v2.1.319 or later. Start a Claude Code session in that directory and accept the dialog. When no dialog appears, set the trust key yourself. One exception applies: Claude Code can skip a directory inside a pull request worktree even after you trust it. Give `--add-dir` the copy in your main checkout instead.